Three quarters of a sailing passage plan is already written, drawing on server tool results, when Claude refuses to go on. The app's current code throws the draft away and asks a second model to begin again.

With fallback credit, a beta on Claude Platform (`fallback-credit-2026-07-01`), continuing is the recommended choice whenever it is possible. The app sends the refused request's partial response back in the retry along with the refusal's credit token. The fallback model then writes only the rest of the plan, and server tools that had finished aren't billed a second time. One cost needs budgeting: the partial response is billed as normal input, with no discount. The credit's lower cache read price applies to tokens that the refused request read from its cache, and the retry must be sent within 5 minutes.